Before a staffing agency adds anything to its recruiters' setup, its operations coordinator writes a short internal note naming each action the add-on brings with it. The recruiters have asked to reach Juicebox from Claude, so she needs the exact names for her note.

She finds them on the Juicebox plugin's page in the Claude marketplace, which describes the plugin as a way to launch sourcing agents and get candidate and usage insights from Juicebox in Claude. Under the heading "Tools", the listing names 12:

- `create_agent`
- `get_agent_schema`
- `get_candidate_details`
- `get_data`
- `get_project`
- `get_schema`
- `manage_agent`
- `ping`
- `resolve`
- `search_shortlist`
- `start_sourcing`
- `whoami`

She copies all twelve names into her note as the tools that the Juicebox plugin for Claude lists.